**How to report token usage and output files at the end of a Skills pipeline (Python)**

The Claude Cookbook notebook "Claude Skills for financial applications", published October 15, 2025, ends its reporting pipeline with a short accounting step. It uses the Anthropic Python SDK (2.0.0 or later) with `claude-sonnet-5-5`. Its helper `create_skills_message` returns a response and a list of download results for each document.

1. Create a counter before the first request, and add each response's usage to it after every step.

```python
pipeline_tokens = {"input": 0, "output": 0}

excel_response, excel_results = create_skills_message(
    client,
    excel_pipeline_prompt,
    [{"type": "anthropic", "skill_id": "xlsx", "version": "latest"}],
    prefix="pipeline_1_metrics_",
    show_token_usage=False,
)
pipeline_tokens["input"] += excel_response.usage.input_tokens
pipeline_tokens["output"] += excel_response.usage.output_tokens
```

Repeat this for the `pptx` and `pdf` steps, which produce `ppt_results` and `pdf_results`.

2. Print total input, total output and combined tokens. The per-document average is the combined figure integer-divided by 3, because the pipeline makes three documents.

```python
print(f" Total Input Tokens: {pipeline_tokens['input']:,}")
print(f" Total Output Tokens: {pipeline_tokens['output']:,}")
print(f" Total Tokens: {pipeline_tokens['input'] + pipeline_tokens['output']:,}")
print(f" Average per document: {(pipeline_tokens['input'] + pipeline_tokens['output']) // 3:,}")
```

3. Join the three result lists and print each successful file's base name and size in KB.

```python
all_results = excel_results + ppt_results + pdf_results
for i, result in enumerate(all_results, 1):
    if result["success"]:
        print(f" {i}. {os.path.basename(result['output_path'])} ({result['size'] / 1024:.1f} KB)")
```

Results whose `success` value is false are skipped, and dividing `size` by 1024 gives the KB figure.